A lower version number might suggest a smaller context window, but among current Sonnet models on the Claude API it does not. The three 5-series models, `claude-sonnet-5-6`, `claude-sonnet-5-5` and `claude-sonnet-5`, each handle 1M tokens of context and 128K tokens of output. Step down to the only current Sonnet below version 5 and both limits hold. That lowest-numbered model is Claude Sonnet 4.6, whose alias, the ID to use, is `claude-sonnet-4-6`.